A developer of a restaurant reservation chatbot wants to know how long each send to Claude takes. She expects to write two callbacks, one for the start and one for the finish, and to share a timestamp between them.

One function is enough with Anthropic SDK middleware, the hook that wraps the HTTP send. The middleware forwards the request by calling the next handler, and that call divides the function: anything before it runs on the way out, and anything after it runs on the way back. The function then returns that call's response or a replacement for it.

In the Python SDK:

```python
import time
from anthropic import Anthropic

def timing_middleware(request, call_next):
    start = time.monotonic()         # on the way out
    response = call_next(request)
    print(time.monotonic() - start)  # on the way back
    return response

client = Anthropic(middleware=[timing_middleware])
```

The duration prints once per attempt, since automatic retries pass through middleware again.